**Q: I wrote a bio for my Claude profile and got a message that it can't be shown. It seems harmless to me. Who decides this, and what can I do?**

Anthropic checks what goes on a Claude profile against its rules. The check covers names, bios, links, photos, and the names of collections, which are groups of artifacts on your profile. If you see a message that something can't be shown on your profile, try something different, such as a reworded bio. If you think the message is a mistake, contact support. Claude profiles are in beta on Ultra plans and aren't available in Claude Mobile.